**Q: How many databases do Capitec's AI guardrails cover, and has AI ever caused an incident there?**

The set-up protects 600 production Amazon Aurora PostgreSQL databases, according to Anthropic's Claude case study on Capitec. Claude reaches that data only through read replicas, and a proxy checks each query's cost and rejects those that are too expensive. Andrew Baker, the South African bank's Group CIO, described the result: "It can't drop tables, it can't delete, it can do nothing, and it cannot shock our ecosystem." On incidents, his statement at the time of the case study was, "We've never had an incident caused by AI to date."